**Starting from `medium` when retesting effort**

`medium` is where effort testing on Claude Opus 5.6 should begin. It's the default on that model and on Claude Opus 5.5, and both models offer the same five effort levels. The labels match, but a given level doesn't correspond to an equal amount of thinking on each. Trying several levels against your own tasks shows which one suits the workload on Claude Opus 5.6.